**After I removed the `skills-2025-10-02` header from my Claude Skills API calls, my code can't find `display_title` and my check for custom Skills stopped matching. What changed?**

Three fields differ once the beta header is gone, and your code has to follow them:

* The Skill's label moves from `display_title` to `display_name`.
* The pointer to the newest version moves from `latest_version` to `latest_version_id`. Its value is now a version ID such as `"skver_01AbCdEfGhIjKlMnOpQrStUv"` rather than an epoch-microsecond string.
* `source` is no longer a plain string like `"custom"`. It is an object:

```json
{"type": "custom"}
```

That last change explains your failing check. Comparing `source` to a string won't match an object, so read `source.type` and compare that value instead.